Before executing any tool call that Claude requested, confirm that the message's stop reason is `tool_use`. A turn whose output missed its schema, marked `schema_enforcement_failed` on models later than Claude 5.5, may still contain calls. The check matters for code you write yourself and for one method of the beta Claude SDK tool runner that executes a failed turn's calls when invoked: `generate_tool_call_response()` in Python, or `generateToolResponse()` in TypeScript.